**A rate limit never shows up as a stop reason**

A handler that branches carefully on `end_turn`, `max_tokens`, `tool_use` and `refusal` still does nothing when a Claude API call hits a rate limit (429) or a server error (500). Those requests failed during processing, so the response holds error details rather than a message with a `stop_reason`. They belong to a separate category, 4xx and 5xx HTTP errors, and an application needs a code path for them apart from its `stop_reason` checks.